**Is there a Claude plugin that lets me run my ad accounts across several platforms in one place?**

Yes. Windsor.ai for Paid Media is a plugin in the Claude marketplace, made by the company Windsor.ai, for creating, changing and reporting on ad campaigns from Claude. The work runs through Windsor.ai. Seven ad platforms are covered: Google Ads, Meta Ads (Facebook and Instagram), TikTok Ads, LinkedIn Ads, Microsoft Ads (Bing), Amazon Ads and ChatGPT Ads. It is more than a reporting tool, since Windsor.ai's listing describes creating and changing campaigns as well as reporting on them.